The nf-core/rnaseq results directory holds three folders, as laid out in the version 3.22.2 reference of the nextflow-development skill in Anthropic's Bio-Research plugin. `results/star_salmon/` contains `salmon.merged.gene_counts.tsv` (raw counts for DESeq2), `salmon.merged.gene_tpm.tsv` (TPM values) and the `*.bam` alignment files. `results/multiqc/` contains `multiqc_report.html`, the quality control (QC) summary. The third folder is `results/pipeline_info/`.